Firmware engineers at a drone maker ask an internal assistant about memory bugs. It runs on `claude-opus-5-5`, and the Python developer wants declined questions to go to `claude-opus-5` first and to `claude-opus-4-8` after that.

Server-side fallback, in beta on the Claude Messages API, accepts that order as a list in `fallbacks`:

```python
client = anthropic.Anthropic()

response = client.beta.messages.create(
    model="claude-opus-5-5",
    max_tokens=1024,
    fallbacks=[
        {"model": "claude-opus-5"},
        {"model": "claude-opus-4-8"},
    ],
    messages=[{"role": "user", "content": "How do I prevent buffer overflows in C?"}],
    betas=["server-side-fallback-2026-07-01"],
)
print(response.model)
```

The call goes through `client.beta.messages.create`, with the beta named in `betas`. The API runs the listed models in order until one answers, and the list can hold up to three. Each entry has to be one of the requested model's permitted fallback models. An entry may also change the settings for its own attempt, such as `max_tokens`.